**A colleague told me the agents in the knowledge-wiki quickstart can overwrite each other's notes, and that this is a known, accepted trade-off. True?**

Your colleague is correct. In this Claude Managed Agents quickstart, agents write directly onto shared wiki pages, so one agent sometimes overwrites another's work. On the busiest entity page, about 5% of the lines filed there lose content. The quickstart's authors say they accept that loss, and they give their reason: "a shared page brings figures from different documents together, where agents can flag disagreements." That matches the wiki's stated aim, which is that conflicts between documents stay recorded as conflicts. The 5% figure applies to the busiest entity page specifically.